**Am I remembering correctly that in the 5-day calendar of Anthropic's close-management skill the tax provision comes the day after the balance sheet reconciliations?**

Yes. In the typical 5-day close calendar of the close-management skill in Anthropic's finance plugin, balance sheet reconciliations fall on T+3 and the tax provision on T+4, where T+1 is the first business day after month-end. T+3 belongs to the accounting team and consolidation, and it also includes intercompany reconciliation, eliminations, the preliminary trial balance and preliminary flux (variance) analysis. Tax, the controller and FP&A are responsible for T+4. Besides the tax provision, that day holds the equity roll-forward, draft financial statements, detailed flux analysis and management review.